**Why a forked Claude Code session has a separate worktree**

A forked session in Claude Code doesn't work in the original session's checkout. It gets a fresh worktree that belongs to it. Sharing the original checkout was the earlier behavior, and it ended on August 4, 2026, with version 2.1.221. The change applies to sessions forked with the `/fork` command.